**Q: Our analysts live in Excel and our deck people live in PowerPoint, and I'd love to give them different skills through the Claude for Office add-in. Can my bootstrap endpoint even tell which app is calling?**

Yes. The add-in always sends an `X-Claude-User-Agent` header to the bootstrap endpoint, the admin-hosted handler that returns per-user config, and that header identifies the Office host. Its form is `claude-<app>/<version>`, where `<app>` is one of `word`, `excel` or `powerpoint` and `<version>` is the add-in build:

```
X-Claude-User-Agent: claude-excel/1.4.2
```

Read the `<app>` part and return different skills or MCP servers for each Office product. The same header also lets you gate the add-in to specific hosts for a given user.